`API Error: 400 Invalid effort level` is an error that can make a Claude Code request fail. The first fix is to update Claude Code to v2.1.314 or later and restart it. If the error persists on that version, check `CLAUDE_CODE_EXTRA_BODY` for an `output_config.effort` key and remove any you find.